# Decision guide: safe mode or a clean configuration directory in Claude Code?

Claude Code offers two ways to test whether your own setup is behind a problem.

**Begin with `claude --safe-mode`.** This flag starts a session without your customizations, such as hooks, skills, plugins, MCP servers, `CLAUDE.md`, custom commands and agents, output styles, keybindings, auto memory, workflows, custom themes, LSP servers, and status line and file-suggestion commands. Permissions, built-in tools, model selection, and authentication are unaffected. If the trouble stops, one of the disabled items is responsible, and you can find it by inspecting what loaded into context, your MCP servers, or your hooks.

**Move to a clean session when safe mode doesn't help or your settings themselves are suspect.** Work from an empty directory, point the `CLAUDE_CONFIG_DIR` environment variable at a fresh directory that stands in for `~/.claude`, and pass `--setting-sources user` to switch off project configuration such as `.claude/settings.json`, `CLAUDE.md`, and `.mcp.json`. Two things carry over: managed settings still apply, and connectors still load if you log in with a claude.ai account.

Repeat the trigger in the clean session and read the outcome:

| Outcome | Meaning | Next action |
| :- | :- | :- |
| Problem gone | The cause is in user or project configuration | Copy `~/.claude.json` and the files in `~/.claude` into the clean directory one at a time |
| Gone, and no copied file brings it back | Project configuration is left to test | From the project directory, launch with the clean `CLAUDE_CONFIG_DIR` but without `--setting-sources user` |
| Problem persists | The cause lies outside user and project configuration | Run `/status` to look for managed settings, and check your shell's environment variables |